**SharePoint files still turn up after a revoke**

During a messy document migration, Anneliese, a publisher's systems administrator, wants Claude to stop citing half-moved manuscripts. She revoked Sites.Read.All, and the files keep appearing.

For Claude's Microsoft 365 connector on work or school accounts, revoking Sites.Read.All alone isn't enough, because Files.Read.All also covers files stored in SharePoint. To block OneDrive and SharePoint files, she revokes Files.Read, Files.Read.All, Files.ReadWrite.All and Sites.Read.All in the Microsoft Entra Admin Center, plus any other Files or Sites permission in the tenant's grant. That blocks file search, folder search, file reads and the file write tools. Email keeps working afterwards, and email attachments stay readable with Mail.Read, so a manuscript that an author sent as an attachment remains within Claude's reach.